A city-council meeting summarizer has fallback code that splits a transcript in half whenever the Claude API says the input is oversized. The code watches for HTTP 413. After a marathon budget hearing, the call fails and the fallback never runs.

The transcript went over the model's context window, the amount of input the model can take in, and the Claude API does not report that as a 413. It returns HTTP 400 `invalid_request_error` with the message `prompt is too long`. The 413 `request_too_large` error covers a request body over the maximum size or image data that is too large. The summarizer should trigger its splitting on both conditions. Because 400 also covers unrelated faults such as malformed JSON or a missing parameter, the check needs to look at the message text as well as the status code.